A marketing-copy generator built on Claude Opus 4.6 has a creativity slider that adjusts sampling values, and a field that sets a fixed token allowance for the model's reasoning. The developer is preparing the Messages API request for Claude Fable 5.2 (`claude-fable-5-2`).

Both controls have to change when migrating from Claude Opus 4.6 or earlier. The parameters behind the slider, `temperature`, `top_p` and `top_k`, should all be removed from the request.

The reasoning allowance is manual extended thinking, written as `thinking: {type: "enabled", budget_tokens: N}`. Claude Fable 5.2 returns a 400 error for it. Adaptive thinking is always on for this model, meaning that it determines when and how much to think. The developer removes the `budget_tokens` configuration and chooses an effort level instead, since the `effort` parameter controls how deeply Claude Fable 5.2 thinks. The default level is `high`.